Hugo loaded a large climate table in Claude, went to a long seminar, and came back to see Claude rerunning the loading code. He feared his data had been wiped.

It hadn't. Claude Science, in beta in Claude, is now used in a chat instead of a separate app, and its code runs in the cloud by default. There, data loaded in memory may be cleared sooner when a chat sits idle. His files aren't deleted, but Claude may need to rerun code to load the data again, which is what he saw.

His officemate on an Enterprise plan hit a different surprise. On Team and Enterprise, some features, such as searching scientific databases and connecting to remote compute, may not be available for an organization.